The meal plan prompt is the worked example that Anthropic's "Building with the Claude API" course uses to apply clear and direct prompting to Claude. It begins as a weak question, "What should this person eat?" The course rewrites it as an instruction: "Generate a one-day meal plan for an athlete that meets their dietary restrictions." The new line opens with an action verb and states the task exactly.